**Q: As I understand it, `allowedAdminConsoleOrgUUIDs` in Claude Code blocks API keys just like `forceLoginOrgUUID`. Is that right?**

No, that is exactly where the two managed settings differ. `allowedAdminConsoleOrgUUIDs`, added in Claude Code 2.1.336, applies the settings of an organization in Anthropic's Enterprise Admin Console after sign-in, and it still allows API keys and tokens. The Claude Code changelog draws the contrast directly: unlike `forceLoginOrgUUID`, the new setting leaves API keys and tokens usable. An admin who wants the Enterprise Admin Console organization's settings applied after sign-in, while people can still use API keys or tokens, would look at `allowedAdminConsoleOrgUUIDs`.